**Questions and Answers on the Litmus MCP Plugin's Server and Credentials**

*What is Litmus MCP?*

It is a plugin on the Claude marketplace, listed at claude.com/marketplace/plugins/litmus-mcp, that links Claude to Litmus Edge industrial devices. The link passes through the user's own Litmus MCP Server.

*Who runs the Litmus MCP Server?*

The user does, on their own network. The extension acts as a bridge between Claude Desktop and that server, so a working setup includes both the extension and a server that the user operates.

*Where does the listing send people for the server?*

It points to a GitHub repository: https://github.com/litmusautomation/litmus-mcp-server.

*Which Claude application does the extension connect?*

The listing names Claude Desktop as the application that the extension bridges to the Litmus MCP Server.

*Where are the user's credentials kept?*

According to the Litmus MCP listing, they are stored in the operating system keychain.

*Where are the credentials sent?*

The listing says that they go to one destination, the Litmus MCP Server that the user runs on their own network. Its exact words are that "your credentials are stored in the operating system keychain and sent only to that server." The statement covers two things: the keychain is where the credentials are held, and the user's own server is their only recipient.